**I'm fairly new to the Claude API's organization endpoints. If all I want is the latest version of one Plugin, I shouldn't need to pull the whole version list, should I?**

Correct, the list is unnecessary for that. The Get Plugin Version endpoint returns a single version of a Plugin, and it covers two cases: it retrieves one version by that version's ID, or it retrieves the Plugin's newest version.

```
GET /v1/organizations/plugins/{plugin_id}/versions/{version}
```

Here `{plugin_id}` identifies the Plugin and `{version}` is the segment for the version you want. The shorter path without `{version}` is List Plugin Versions, which is the one to call when you want to see a Plugin's versions together, newest first.